**Q: I just need to set up a workspace on Claude Platform on AWS and I'd rather not write API calls. Is there a UI for that? And what about encryption keys?**

Yes, you have two consoles to choose from for workspaces. The AWS Console lets you create, update or archive them. The Claude Console supports the same three operations, provided you hold the Admin role. Both are alternatives to the Admin API routes under `/v1/organizations/workspaces`.

For encryption keys, the Claude Console lets you register a key and attach it. Registration is also possible through the Admin API with `POST /v1/organizations/external_keys`, which needs the `RegisterKey` IAM action.